Private details such as pay, ID numbers, or health conditions are meant to be stored only at the user's request, under instructions given to Claude in Claude Desktop 20.10192.0 or later on third-party (3P). The same versions direct Claude to record the user's statements and leave out its own conclusions. Version 20.12914.0 adds a direction to revise a stored private detail once the user reports a change. The app does no verification that the saved files comply, since these rules exist only as instructions for how Claude writes its memory files.